Jamal logs the pages he reads on his phone's home screen, and the same tracker on his tablet doesn't show the total. With custom widgets in Claude for Android (beta, on Pro, Max, and Ultra), counts, lists, and other entries are saved on the device where they were entered. They don't sync to another device and aren't in backups, though a widget can send them to an allowed site, a connected app, or Claude.

He was about to clear the app's storage, which would erase his tally. Entries are also lost when he uninstalls Claude, signs out, or his session ends, for example when it expires or he uses Log out of all devices. Other cases include moving to a new phone and deleting the widget or its artifact.